**Glossary: verbs used when responding to a flagged agent**

These terms come up after risk detection flags an agent in Claude Managed Agents. Several sound alike but act on different things and carry different costs.

**Pause.** Acts on the whole agent. An administrator uses it to stop the agent before the fix is in place. Every running session stops, and no new session can begin. The sandboxes of all the agent's sessions also end, and they don't return when the agent is resumed.

**Automatic pause.** A risk detection setting. While it is on, a manual resume isn't necessarily final, because the next check can pause the same agent again.

**Interrupt.** Acts on a session that is still running. After the agent is fixed, its existing sessions need their tools updated or need to be archived, and any running session is interrupted before either of those steps.

**Archive.** Acts on one session, as the alternative to updating that session's tools. An archive is permanent, and the archived session can lose its files, so it deserves a deliberate choice.

**Dismiss.** Acts on a flag that was a mistake. The administrator finds the session's row, opens its menu (⋯), and clicks **Dismiss session**. A dismissal is irreversible.

Three of these terms involve something that can't be recovered: archiving and dismissing have no undo, and pausing ends sandboxes that resuming leaves ended.